Hana's repository has a `.claude/` folder at the root and another inside the billing service. Both define an agent called reviewer. She starts Claude Code from the billing directory and wants to know which reviewer she gets, and where a workflow she saves for the project will land.

Claude Code 2.1.178 (June 15, 2026) set a proximity rule for nested `.claude/` directories. When names collide, the agent, workflow or output style closest to the working directory wins. From the billing directory, the billing service's reviewer is the one used.

The same release changed saving: a project-scope workflow save targets the closest existing `.claude/workflows/` directory. If the billing service already has that folder, Hana's workflow goes there; the rule picks among folders that already exist.